A manufacturing engineer is asked to quote revision 2 of part PN-4471-B, but the operation steps on file are for revision 1. Their run time is also in minutes while the shop's recorded results are in hours.

The claude-for-manufacturing plugin (anthropics/claude-plugins-official) addresses both issues in its consolidated dataset contract. On the `routings` tab, a `routing_mismatch` value of `revision_mismatch` means the routing is not a basis for the revision being quoted. It may be shown as superseded, but it is never priced from.

For time units, when `run_time_unit` is `undeclared` or `time_unit_flag` is set, the value is reported in its original unit. It is not used for any comparison or hours figure until the plant says what the unit is. The contract's example flag reads "routing in min, actuals in h - not converted", and neither value is rewritten.